**Trimming saved history in a warehouse agent**

A developer's inventory agent calls tools to check stock and place reorders through the Claude API. To keep her database small, she plans to save only Claude's visible replies and tool calls, and to discard the reasoning parts of each response.

Those parts are thinking blocks, which come from the work that Claude does before it answers. During a tool loop, where Claude calls tools and the app returns results, you have to store thinking blocks and send them back. Her plan would break that rule.

Outside a tool loop, sending them back is recommended, because the models that keep earlier blocks use that reasoning. One simple design covers both cases: save the thinking blocks with the rest of each assistant turn and include them when sending the conversation in the next request.